**If Anthropic runs Claude Platform on AWS, I assume that leaving Bedrock means Anthropic invoices us, we drop IAM, and the spend stops counting toward our AWS commitment. Right?**

None of those three things happens. After a migration from Amazon Bedrock to Claude Platform on AWS, the invoice still comes from AWS, and AWS commitment retirement stays as it was. AWS IAM with SigV4 request signing also remains available as a way to authenticate, although the SigV4 service name becomes `aws-external-anthropic`.

One billing detail does change, and your finance team should hear about it. Bedrock usage is billed as a native AWS service, whereas Claude Platform on AWS is billed through AWS Marketplace. The invoicing party is unchanged, and only the channel differs.